Customers of a grant-finding service for nonprofits pay a flat fee per search, so no search can be allowed to cost more than five dollars. The developer has a prompt line asking the agent to stop when it feels it has done enough, which guarantees nothing.

On Claude Managed Agents, a session budget is a hard stop on spend that the platform enforces. It is a dollar cap on one session's list cost, which the platform meters for tokens, web searches, and session running time. Searching and running time therefore count toward the cap along with tokens.

The amount is given in cents: "500" is $5. The budget works on any model with a list price. If the service starts its sessions through a deployment, the deployment applies the same budget to each session it starts. The session pauses at the cap or a fraction past it.